**Q: Getting a 400 when validating an MCP OAuth credential from a `limited` sandbox, and a 403 when updating it. Related?**

Probably, because both match restrictions that are already in force for `limited` cloud sandboxes in Claude Managed Agents (beta). Validating an `mcp_oauth` vault credential from the sandbox fails with 400 when the key belongs to the session's organization, and with 400 or 403 when another organization owns it.

Creating or updating an `mcp_oauth` vault credential with a `refresh` block included (`Refresh` in the C# and Go SDKs) fails with 403 for a key from any organization. Neither error waits for the staged rollout that begins on December 14, 2026. Changing keys won't help, so make both calls from outside the sandbox.